`compaction` blocks, the summaries produced by threshold compaction (beta `compact-2026-01-12`), act as a cutoff in a Claude Messages API request: every content block ahead of one is ignored. A client therefore has two options. It can leave the original messages in its list and let the API remove the compacted content, or it can drop them manually and send only the block onward. Async tools narrow the choice. A tool call can still be running at the block, so only keeping the originals is always safe.